**A run-status dashboard and encrypted results**

*My Go dashboard decides whether Claude's code run went well by printing stdout. For some runs there's nothing usable to print. What should the status line show?*

Check `b.Content.Type` on the `CodeExecutionToolResultBlock`. If it equals `"encrypted_code_execution_result"`, the result is encrypted and its stdout cannot be read. The Anthropic Go SDK still exposes two fields you can report: the exit code in `b.Content.ReturnCode` and the error stream in `b.Content.Stderr`. Build the status line from those.

```go
case anthropic.CodeExecutionToolResultBlock:
    if b.Content.Type == "encrypted_code_execution_result" {
        fmt.Println("encrypted output, exit:", b.Content.ReturnCode, "stderr:", b.Content.Stderr)
    }
```

Use `b.Content.Stdout` only when the type is `"code_execution_result"`. Any other type is an error, and its reason is in `b.Content.ErrorCode`.